**One approval function for agent tools and MCP tools in Rust (Managed Agents)**

A single check taking a name and an input can judge both kinds of paused call in Claude Managed Agents (beta). You write that check, `approve`, and it must not allow everything. For MCP calls it receives `server/tool`, built from `call.mcp_server_name` and `call.name`. Calls not marked `Ask` fail the match guards and get no reply. The verdict travels as `BetaManagedAgentsUserToolConfirmationResult::Allow` or `::Deny` inside `user_tool_confirmation`, answering `AgentToolUse` and `AgentMcpToolUse` alike.

```rust
// Decision = BetaManagedAgentsUserToolConfirmationResult, UserEvent = BetaManagedAgentsEventParams
let confirm = |id: &str, allowed: bool| {
    let decision = if allowed { Decision::Allow } else { Decision::Deny };
    let reply = UserEvent::user_tool_confirmation(id, decision);
    events.send(EventSendParams::builder().session_id(&session.id).events([reply]).build())
};

// Match arms; Permission = BetaManagedAgentsAgentEvaluatedPermission,
// Event = BetaManagedAgentsStreamSessionEvents
Event::AgentToolUse(call) if call.evaluated_permission == Some(Permission::Ask) => {
    confirm(&call.id, approve(&call.name, &call.input)).await?;
}
Event::AgentMcpToolUse(call) if call.evaluated_permission == Some(Permission::Ask) => {
    let name = format!("{}/{}", call.mcp_server_name, call.name);
    confirm(&call.id, approve(&name, &call.input)).await?;
}
```